`make create-runtime` is the target in the Long-Horizon Coding Agent Demo (anthropics/riv2025-long-horizon-coding-agent-demo, now archived) that creates the AWS Bedrock AgentCore runtime, and it is run the first time only. Its output contains an `agentRuntimeId`, which goes into Makefile.local under the name AGENT_RUNTIME_ID. After that, a second target updates the runtime environment.

```bash
make create-runtime
# Copy the agentRuntimeId from the output into Makefile.local as AGENT_RUNTIME_ID
make update-runtime-env
```